**A web page that tries to give the desktop agent orders**

Suppose a page open on the desktop displays text urging the agent to switch windows and type something. What appears on screen steers Claude's next action, so pages and notifications can attempt exactly this, or attempt to set off an action with real effects. For developers using the beta computer toolset in the Python or TypeScript SDK, the rule is not to execute such content or forward it unchecked. It covers window titles and the clipboard's text too. The safety step is to treat everything on the screen as untrusted.